# Self-test: access errors for Claude across platforms

Cover each answer and try the question first.

**1. Name three states of an API key that lead the Claude API to return 401 `authentication_error`.**
The key can be malformed, revoked or expired. The status points to an issue with the credential.

**2. A service on Claude Platform on AWS gets a 401. What else could be wrong?**
The AWS credentials or the SigV4 signature on the request could be at fault. On Claude Models on Google Cloud (Anthropic managed), the counterpart is a problem with Google Cloud credentials.

**3. A browser request receives a 401 beginning `CORS requests are not allowed for this Organization` and continuing `because of its settings`. Does that ending indicate zero data retention (ZDR)?**
It doesn't. Data retention arrangements such as ZDR produce `because of custom retention settings`, and that ending is reserved for them. Every other setting that blocks browser requests produces `because of its settings`. In both cases the request has to be sent from your own back end.

**4. Which system checks a request first on Claude Models on Google Cloud (Anthropic managed)?**
Google Cloud does, before it forwards the request to Anthropic.

**5. What should be verified after a 403 on that platform?**
Make sure that the project has `claude.googleapis.com` enabled and that the caller's IAM role, its set of Google Cloud permissions, allows the request.

**6. Which IAM role clears `Permission 'UNKNOWN' denied`?**
None does. The message appears when Google Cloud doesn't offer the route, so examine the request's path.